To tidy up after administrative work, a developer on a concert-ticketing assistant habitually signs out of everything in the `ant` CLI, then wonders where his staging and production logins went.

`ant auth logout --all` removes every profile (named, saved login) and every credential, not only the privileged one. His concern is valid, since a login that names a profile makes it active and a privileged profile shouldn't stay active. When another profile exists, though, the remedy is to switch to it:

```sh
ant profile list
ant profile activate <profile>
```

The profile to activate is the one marked `*` before the privileged login, or another listed one if none was marked or the privileged one was. The full logout applies only when there is no other profile to activate, and it is run in this form:

```sh
env -u ANTHROPIC_BASE_URL ant auth logout --all
```